# Should the agent keep its advisor? A decision guide for Claude Managed Agents

An advisor in Claude Managed Agents (beta) is a second model that a session's primary thread can ask for strategic guidance, such as planning an approach or reviewing work. These questions help you decide whether an agent of the `multiagent_20261001` type should keep one. That type and advisor models are not offered on Amazon Bedrock.

**How long do your sessions run?** Every consultation hands the advisor the primary thread's conversation up to that point. A consultation near the end of a lengthy session therefore consumes more input tokens than one near the start.

**Which price applies?** The advisor model's, not the agent model's. If an agent on `claude-sonnet-5` consults `claude-opus-5-6`, the consultation is charged at the `claude-opus-5-6` rates. You can measure the effect in two places: the advisor thread's usage and the session's totals.

**Do you cap spending?** A session budget includes consultations, valued at the advisor model's list price. Budget amounts are in cents, so "500" means $5.

**Can caching settings change the cost?** There are none to adjust. The platform applies prompt caching on the advisor's side by itself.

**If you decide to remove it,** update the agent and state the removal explicitly inside its `multiagent` block:

```json
"advisor": { "type": "disabled" }
```

Dropping the `advisor` key from the update does not work. On an agent that already has the `multiagent_20261001` type, anything an update omits retains its stored value, so the advisor would stay in place. The same rule saves effort elsewhere: the `subagents` and `workflows` settings survive the update without being sent again.